**Q: Which skills come with Semrush Skills - Automations.app? I count six on the listing, is that right?**

Six is the number shown under "What's included" on the Claude marketplace listing for the Semrush Skills - Automations.app plugin. They are:

- `semrush-api-budget-review`
- `semrush-backlink-audit`
- `semrush-backlink-gap`
- `semrush-keyword-gap`
- `semrush-keyword-research`
- `semrush-on-page-opportunities`

Two of them deal with backlinks (reviewing Backlink Audit findings and planning Backlink Gap analysis), and two deal with keywords (Keyword Gap comparisons and Keyword Magic Tool research). Of the remaining pair, one prioritizes On Page SEO Checker ideas and the other plans a review of Semrush API quota, entitlement, licensing and read-only queries.